Before promising a customer that a crop-advisory agent can run on whichever cloud the farm cooperative already pays for, a solutions engineer wants to know where packaged agronomy procedures can be given to the agent, and whether the capability is still in beta.

The capability is skills in Claude Managed Agents, which are reusable, filesystem-based resources that give an agent domain expertise. Skills are in beta, and the beta header is `managed-agents-2026-04-01`. Four platforms offer them, each with beta status:

- Claude API
- Amazon Bedrock
- Claude Platform on AWS
- Claude Models on Google Cloud (Anthropic managed)

The engineer can therefore list all four as options, labeled as beta. One difference belongs in the proposal: on Amazon Bedrock, agents get their skills from folders, without the Skills API or a GitHub repository.